# Invariants of the Compliance API Activity Feed backfill loop

A backfill pages through older activities with a cursor, the opaque `last_id` value passed back as `after_id`:

```text
cursor = stored_cursor
loop:
  if cursor is not null:
    page = GET /v1/compliance/activities?after_id={cursor}&limit=100
  else:
    page = GET /v1/compliance/activities?limit=100
  store(page.data)
  if page.last_id is not null:
    cursor = page.last_id
  if not page.has_more: break
persist(cursor)
```

**Invariant 1: the cursor never passes unstored data.** `store(page.data)` runs before the assignment, so the cursor only ever points past pages that have been saved.

**Invariant 2: a good cursor is never replaced by null.** When `last_id` is null, the guard leaves the previous value in place.

**Invariant 3: the saved position covers a finished walk.** `persist(cursor)` is outside the loop and executes only after `has_more` turns false.

**Invariant 4: every stored row has the same core.** Each activity carries `id`, `created_at` (RFC 3339), `organization_id`, `organization_uuid`, `actor`, and `type`. The store must accept `null` in both organization fields, which happens for events not tied to an organization, such as activities belonging to an account. On a copied activity, those fields name the organization it was copied to. Additional fields, such as `claude_chat_id` or `claude_file_id`, depend on the type.

**Not an invariant: a walked time range is complete.** A `ccr_session_deleted` activity, which records the deletion of a session in the cloud, can arrive hours or days after the Compliance API or your retention policy deletes the session's chat. Its `created_at` is still the deletion time, so it appears in a stretch the loop may already have passed. Query older windows again with `created_at.gte` and `created_at.lt`, and deduplicate the results on `id`.